Assess is the first stage of the four-stage change management framework (assess, plan, execute, sustain) in the change-request skill of Anthropic's Operations plugin. It poses four questions: "What is changing?", "Who is affected?", "How significant is the change?" and "What resistance should we expect?" The significance question is answered on a three-level scale of Low, Medium or High.